**Fields of an `INVALID_JSON` error `tool_result`**

A `tool_result` block that reports invalid streamed tool input to Claude has four fields. `type` is `"tool_result"`, `tool_use_id` identifies the failed call, `is_error` is `true`, and `content` holds the `INVALID_JSON` wrapper serialized to a string, which explains the escaped quotes:

```json
{
  "type": "tool_result",
  "tool_use_id": "toolu_01A09q90qw90lq917835lq9",
  "is_error": true,
  "content": "{\"INVALID_JSON\": \"<the unparseable input you received>\"}"
}
```

Applications that use the Claude API's fine-grained tool streaming send this block when accumulated input does not parse. It is not used for a strict tool call whose block stays open.